**How do I cap a runaway session? I'm looking for the budget setting on Claude Managed Agents in Amazon Bedrock and coming up empty.**

You won't find one, because session budgets are not available in Claude Managed Agents on Amazon Bedrock (beta). The replacement lives in your own code: track each session's `usage` field (`Usage` in the C# and Go SDKs) in your application.

That makes the limit your application's job. You choose the threshold, compare each session's `usage` against it, and decide what to do when a session passes it. In the Python SDK, sessions are under `client.beta.sessions` on the `AnthropicBedrock` client. AWS operates and bills the service, and AWS's guide to Claude Managed Agents has a Charges section.